An older Security posture event may show identical `status` and `previous_status` values while labeling the save as a change. In the Activity Feed of Anthropic's Compliance API, this pattern comes with a `created_at` on or before October 23, 2026 (UTC). Through that date, the feed could log a same-value save of a security control attestation under the `action` value `changed`, although the documented value for that kind of save is `renewed`.